**Changing the tool list after Claude has already thought**

On a Claude model with preserved thinking, a thinking block becomes invalid to resend once the content ahead of it is altered. Changing the tools does this, and so does rewording the system prompt or editing an earlier message. An application caught in this state can proceed by dropping the thinking blocks that are now invalid. Prevention means adding new information as appended updates instead of modifying what was sent before. The Claude API signals the problem with `The block is bound to a different conversation`.